To find the AI concern that matters most in their own teaching, an educator can begin from a prepared list, select one or two items or something else entirely, and write a short note explaining why it matters where they work. This is Part I, "Name the ethical tensions," of the ethics exercise in Claude Academy's AI Fluency for K-12 Educators course. The list offers six options: bias, dependency, de-socialization, environmental impact, equity of access and student agency.